A `tool_removal` block, appended to a Claude conversation that is already running, delivers the removal of a tool for safety reasons. Its counterpart for instructions is an appended system message, which carries an instruction changed for safety. Under preserved thinking, ordinary updates to `system` and `tools` are reserved for new conversations, but safety changes are not held back that way and reach running conversations too.